**Finding organization plugins and skills for a Slack channel**

While adding a plugin or skill to a Slack workspace or channel, it became possible on December 1, 2026 to search through the rest of the organization's library. The people who could do so were Owners and some admins. The search was located in the admin settings of Claude Tag and was reported in the Claude Code 2.1.334 release notes.